Henrik sells outdoor gear online and needs copy for a new stove. Backpackers, car campers and gift buyers might each respond to different wording, but he is unsure which versions are worth writing, and the answer changes with every product.

A working starting point exists in the Claude Cookbook: the Python recipe on the orchestrator-workers pattern, published December 19, 2024. In this pattern an orchestrator LLM plans subtasks and worker LLMs complete them. The recipe's example system takes a product description request and does four things:

1. It analyzes what types of marketing copy would be valuable.
2. It dynamically generates specialized task descriptions for the workers.
3. It produces multiple content variations optimized for different audiences.
4. It returns coordinated results from all workers.

Henrik would submit his stove request and leave the choice of variations to the orchestrator.